A museum's part-time development officer has confirmed that her institution qualifies for a state grant. Now she needs to know whether she can actually get the application in on time.

That is the third check, compliance mechanics, in the go/no-go reference of the grant-rfp-writer skill from Anthropic's Small Business plugin. The reference says these items are not disqualifying in themselves, but they decide whether the deadline is reachable. She confirms:

- The submission deadline, with its time zone, and how many working days remain
- Portal registration
- Format constraints: page limits, font and margins, file format and size
- Required forms and attachments, and which need wet or electronic signatures
- The question deadline, usually well before submission and the only chance to resolve an ambiguity
- Any pre-bid conference or site visit, which is sometimes mandatory, in which case missing it disqualifies the bid